**Getting the complete URL of an Anthropic SDK request from a span**

For each request, the Anthropic SDK assembles a complete URL on its OpenTelemetry span from five parts: the scheme (`url.scheme`), the host (`server.address`), a port if the base URL specifies one, the path (`url.path`), and the query string (`url.query`). One exception applies in metadata-only mode: if the mode drops the query string because of a sensitive parameter like `email`, the assembled URL disappears with it. The combined value is stored in `url.full`.